A hobbyist wants her finance chatbot to pull exchange rates from one particular API using shell commands in its workspace, but the container can't reach it. The block is deliberate in the CopilotKit finance assistant quickstart (anthropics/claude-quickstarts). Its chat endpoint has no auth, so setup provisions the agent for a small blast radius, limiting what could go wrong if the endpoint is misused.

The environment's container has no outbound network: it is set to `networking: limited` with an empty `allowed_hosts`. Bash and files still work, so the agent can run calculations. If the agent needs to reach specific APIs, the hobbyist adds those hosts to `allowed_hosts` in `environments/financial-assistant.yaml`. She then runs a bare `ant apply`, the command that publishes changes made under `agents/` or `environments/`.